Priya, a product manager, asked Claude for a quarterly review deck and has two plans for it: give a colleague access to the same deck, and have one slide pull fresh numbers from a tool that she connected to Claude. Neither plan works with Design and Slides in Claude Desktop on third-party (3P), the features that let users ask Claude for a design or slide deck and edit the result directly.

Sharing with other users is not available for designs and decks. They also can't use connectors, so the deck itself can't call the connected tool.

To get the content to her colleague, Priya can open the deck, click **Export**, and pass along the file. Decks export to PowerPoint, PDF, and HTML, and designs export to HTML, PDF, and PNG.